**Design note: joining Claude API spans to a PHP service's trace, with and without the SDK**

Our service reaches the Claude API along two paths. One uses the Anthropic PHP SDK and the other sends raw HTTP requests. Both should appear in our OpenTelemetry traces, which are trees of spans, each span timing one operation.

*Shared startup.* A tracer provider (`$tracerProvider`, the source of spans) is registered globally through `OpenTelemetry\SDK\Sdk`, together with `OpenTelemetry\API\Trace\Propagation\TraceContextPropagator`. An ordinary `Anthropic\Client` follows.

```php
Sdk::builder()
    ->setTracerProvider($tracerProvider)
    ->setPropagator(TraceContextPropagator::getInstance())
    ->buildAndRegisterGlobal();

$client = new Client();
```

*SDK path.* We fetch a tracer from `OpenTelemetry\API\Globals`, start and activate a span, and run the SDK call in `try`. Cleanup goes in `finally`. The call shown posts a `user.message` event to an existing `$session` through the SDK's beta namespace.

```php
$tracer = Globals::tracerProvider()->getTracer('my-service');
$span = $tracer->spanBuilder('summarize_issues')->startSpan();
$scope = $span->activate();

try {
    $client->beta->sessions->events->send(
        $session->id,
        events: [[
            'type' => 'user.message',
            'content' => [['type' => 'text', 'text' => 'Summarize the open issues']],
        ]],
    );
} finally {
    $scope->detach();
    $span->end();
}
```

Because the message is sent while `summarize_issues` is active, the call becomes part of our trace.

*Raw HTTP path.* No Anthropic SDK is involved here, so we propagate the context ourselves. While our span is active and before the request goes out, we inject its trace context into the header array:

```php
TraceContextPropagator::getInstance()->inject($headers);
```

The same line applies to any other client that stands in for the SDK.